**MCP log levels `error`, `critical`, `alert` and `emergency`**

In Model Context Protocol (MCP) Logging, deprecated as of protocol version `2026-07-28`, the four most severe log levels rise in this order. `error` covers error conditions, with operation failures as the typical case. `critical` covers critical conditions, such as the failure of a system component. `alert` means that action must be taken immediately, for instance when data corruption is detected. `emergency` means that the system is unusable, as in a complete system failure.